**A placeholder doesn't hide a token from developers**

Elif is adding a remote MCP server to the `managedMcpServers` key of a Claude apps gateway policy, which provides servers to every matching Claude Code client. The server needs a token in a header. She plans to write a `${VAR}` placeholder in `gateway.yaml` and assumes developers will see only the placeholder.

They will see the real value. The gateway resolves each `${VAR}` from its own environment at boot through secret expansion, before it runs the entry checks, and boot fails if the variable is undefined. Every matching client then receives the literal value and can read it.

The placeholder keeps the token out of the file, but not off developer machines. Claude Code's header guidance for provided servers applies to the expanded value. The key needs Claude Code v2.1.259 or later on the gateway server and on clients.